**Decision guide: which permission policy should a Managed Agents custom tool have?**

A custom tool in Claude Managed Agents is a tool that your application runs on the agent's behalf. Its `permission_policy` can be `always_allow`, `always_ask` or `auto`, and `always_allow` applies when you set nothing. These questions lead to a choice.

*Is the tool already in an agent?* Keep its current policy unless the person who owns it asks for a change. The remaining questions concern new tools.

*Must a person sign off on each call?* Choose `always_ask`.

*Are the tool's effects impossible to undo?* That also calls for `always_ask`.

*Could text relayed from an end user trigger the tool, when that text alone should not be enough?* Use `always_ask` here too.

*None of those apply, and does your client read `evaluated_permission` on each `agent.custom_tool_use` event before running anything?* Then `auto` is the recommended policy. Because `auto` works from the tool's name and description, write a description that states what the tool changes. "Handles tickets" gives it little to work from, while "Closes a support ticket and emails the customer" names the effects.

One check comes before either `auto` or `always_ask` goes live. If the tool is served by the SDKs' session tool runner or environment worker, upgrade to the latest SDK first. An older release can execute every call it sees, denied ones included. The latest release holds an `ask` call until your code has sent the `user.tool_confirmation` event for it, and the types for the new permission fields also require that release.